Claude Platform on AWS works with these Anthropic Terraform provider resources, along with any data sources they have:

* `anthropic_workspace`, `anthropic_external_key`, `anthropic_telemetry_destination`
* `anthropic_beta_agent`, `anthropic_beta_environment`
* `anthropic_beta_vault`, `anthropic_beta_vault_credential`
* `anthropic_skill`
* `anthropic_beta_memory_store`, `anthropic_beta_memory`

Five more types are usable on the platform: `anthropic_beta_skill`, `anthropic_beta_telemetry_destination`, `anthropic_beta_workspace`, `anthropic_compliance_settings`, and the `anthropic_models` data source. Every type with `beta_` in its name calls a beta API.